**What a tool can return to Claude in the Messages API**

Tool output is not limited to a plain string in the Claude Messages API. It can instead be an array mixing text, image, document, `search_result`, `tool_reference` and `browser_state` blocks, or it can be left out altogether. The output goes in `content`, next to a `tool_use_id` made of letters, digits, underscores and hyphens, and an optional `cache_control`. This is the `tool_result` block.

```json
{
  "type": "tool_result",
  "tool_use_id": "example_id_4",
  "content": [
    {"type": "text", "text": "Chart attached."},
    {"type": "image", "source": {"type": "url", "url": "https://example.com/chart.png"}}
  ]
}
```